**Stale MCP caches caused by an overlong time to live**

A Model Context Protocol (MCP) client could hold on to an outdated list far longer than wanted if a server, through misconfiguration or malice, declares an excessively long freshness period. The client is not bound by that number. It may disregard it, or fetch again whenever it suspects the data has changed, which is why the danger is judged minimal. Client implementations should still cope gracefully with unexpected values. The field at issue is `ttlMs`, in milliseconds, and the assessment belongs to SEP-2549, a Final proposal created 2026-04-09 that omits later protocol changes.